# Incident Review: An Overnight Migration Agent That Sat Idle Until Morning

**Summary.** A team ran a code migration on Claude Managed Agents, in a session created with a $20 budget. The agent stopped partway through, and the team's watchdog script failed to restart it.

**What the platform did.** Ahead of every model request, Managed Agents compares the session's consumed list cost with its cap. Once the cost had reached $20, the check paused the thread. The session was not terminated. It went idle with `stop_reason: budget_reached`.

**What the watchdog did.** The script treated any idle session as stalled and sent a `user.message` saying "continue". Each attempt returned a 400. The error named the only events a session accepts at its cap, called settle events: `user.tool_confirmation`, `user.tool_result`, `user.custom_tool_result` and `user.interrupt`. A message starts new work, so it is refused. The script retried the same request all night.

**Root cause.** The watchdog assumed that some event could wake the session. None can, including the four settle events. A session paused at its cap resumes only through a change to its budget.

**Recovery.** An engineer updated the budget to $35. The update was accepted and the paused work resumed automatically, with no follow-up message.

**Changes to the runbook.**
- On `budget_reached`, the watchdog stops sending messages and pages an owner.
- The owner either sets the budget to a value above the consumed list cost or removes it with `"budget": null`.
- The test for a new value is consumed cost, not the previous cap. The new figure may be higher or lower than the old one as long as it exceeds what has been consumed.